**What do I need to set up so Claude Tag triages support escalations on its own?**

Three things need to be in place. First, connect your team's ticketing tool so that Claude Tag can work with your tickets. Second, give Claude Tag the triage job as a standing responsibility, meaning an ongoing job for the channel. Third, turn on proactive replies for the escalations channel. With proactive replies on, Claude triages each escalation without anyone tagging it. If automatic replies are off for the channel, escalations reach Claude only when someone tags Claude in their thread.